Say three custom connectors point at the domain of an MCP tunnel that your Claude Enterprise organization just archived because of a compromise. None of the three carries over to the replacement, so you add them again when the new tunnel is set up. The old entries have to be removed by an Owner (an Owner or Primary Owner), unless someone has already done it. The place for that is https://claude.ai/admin-settings/connectors, the **Organization settings > Connectors** page.